**Q: I have a federation rule's ID. How do I see which workspaces it's turned on for?**

Use the Claude API's List Federation Rule Workspaces endpoint. Send a GET request with the rule's ID in the path:

```
GET /v1/organizations/federation_rules/{federation_rule_id}/workspaces
```

The response lists the workspaces where that federation rule is enabled, and all of the enablements arrive in one response. The call needs an OAuth access token with the `org:admin` scope, and an Admin API key will not work. The list holds explicit per-workspace enablements only, so if the rule uses `applies_to_all_workspaces` or a legacy single `workspace_id`, look at those fields on the rule as well.